**Privacy protections for model improvement on Claude consumer plans**

Anthropic's privacy protections for model improvement cover Claude Free, Pro and Max, along with Claude Code when it is used with one of those accounts. They apply once a user allows their chats or coding sessions to be used to help improve Claude. The protection comes in several layers rather than a single safeguard: the data is de-linked from the user ID before review, access is limited to a small number of model training personnel, and sensitive data is filtered or obfuscated.